**Briefing: the pre-launch check-in in eval-audit-and-sweep**

*Context.* One use of Anthropic's eval-audit-and-sweep skill, from the anthropics/cwc-workshops repository, is determining which Claude model and inference parameters give the best quality-per-dollar and quality-per-second for a user's task. It does this with a parameter sweep over the user's existing LLM eval; its other use is auditing that eval's quality and reliability. A sweep fills a grid in which each cell is one pairing of a model with parameter settings.

*What gets confirmed.* The skill's "Check in before launching" step has Claude call `AskUserQuestion` and settle four matters in one pass:

- which models the user has access to
- how many examples to run per cell
- how many trials to average over
- a concurrency cap, if rate limits are a worry for the user

*How the model question is worded.* By default, Claude presents all three model families already selected. The prescribed phrasing is "deselect any model you don't have API access to," and the skill contrasts this with asking "which do you want." The question is therefore about access, not preference.

*How large the grid is.* The grid crosses every model the user can call with every applicable parameter dimension, forming the full cross-product. Claude is instructed not to invite the user to trim it.

*When to warn.* If fewer than two models remain after the access check, Claude must say so before the sweep launches. A sweep in that condition will only rank parameter settings within one model, and it will not answer the question "which model."